A business student writing a paper on app-only banks wanted an example of one that holds a real banking licence and also uses AI in its daily operations. N26 fits that description, and Anthropic has published a customer story about its use of Claude. N26 is a fully licensed bank. The experience it offers is 100% digital and is powered by advanced digital, data and AI technologies. Its customers are described as diverse and digital-native, and they are spread across 24 European markets. For the student's paper, the licence mattered as much as the technology: N26's status as a fully licensed bank shaped what it required when it chose an AI model, namely regulatory compliance, security and scalability.